**Number of primary endpoints in the NIH/FDA protocol template**

The NIH/FDA clinical protocol template in Anthropic's anthropics/healthcare clinical-trial-protocol skill advises that there should generally be just one primary endpoint, the measurement on which a study is judged to have met its objective. That endpoint should provide a clinically relevant, valid and reliable measure of the primary objective. According to the template, additional primary endpoints may require an adjustment to the sample size calculations and p-value threshold, although this is not always the case. Its example is that many trials of medical devices have primary endpoints for both safety and effectiveness.